**"Validation Errors" handling in the Zoom plugin's meeting lifecycle example**

The "Validation Errors" snippet in the Zoom plugin's meeting lifecycle example (`partner-built/zoom-plugin` in Anthropic's knowledge-work-plugins GitHub repository) sorts failed create-meeting calls by the text of the error message. A message containing `Invalid field` is logged as a validation error, with a reminder to check things such as the `start_time` format and the `type` value. `User does not exist` is reported as an invalid `userId`. Every other error is rethrown. `createMeeting` is the example's helper that sends the request to the Zoom REST API.

```javascript
try {
  await createMeeting(accessToken, meetingData);
} catch (error) {
  if (error.message.includes('Invalid field')) {
    console.error('Validation error:', error);
    // Check start_time format, type value, etc.
  } else if (error.message.includes('User does not exist')) {
    console.error('Invalid userId');
  } else {
    throw error;
  }
}
```